On her small laptop screen, Amara, a technical writer, finds that a panel drawn by a Claude Code mod is too cramped to read. Later in the day, the same panel takes up space she would rather give to the conversation.

Two resize actions solve this, both in Claude Code's `Pane` keybinding context, which is active while a mod's pane has keyboard focus. `pane:grow` gives the pane more room and is bound to Ctrl+X Left and Ctrl+X Up. `pane:shrink` gives it less room and is bound to Ctrl+X Right and Ctrl+X Down. Each shortcut is a chord: Amara presses Ctrl+X first, then the arrow key.

Which dimension changes depends on where the pane sits. Beside the transcript, growing and shrinking alter its width. Above the prompt, they alter its height. Ctrl+X Up therefore widens a pane placed beside the transcript, even though the arrow points up.